**Q: What's a "de-fluff pass", and how often does an eval tuning loop for a Claude app need one?**

A: It is a cleanup that strips vague, unfalsifiable advice from the prompt, and it belongs in every round. During eval hill-climbing, where you change a Claude-powered app and re-run a fixed eval repeatedly, prompts accumulate such advice like sediment when nobody clears it. A line such as "be thoughtful and thorough" is the type to question, since no transcript could show it was broken. The buildup has two costs: it spends tokens, and it dilutes the instructions that actually matter.